**Telling whether an agent is busy, idle or waiting on you**

A Claude Managed Agents session that seems quiet might be running, might be idle, or might need your approval before it goes on. A status bar distinguishes these cases in the terminal view of `ant beta:sessions connect`, which also lists messages and tool calls live, with how long each call took and how it turned out. If the view will not take input, check the session's state, because a deleted or `terminated` session gives a read-only view. The command needs `ant` CLI version 1.32.0 or newer.